Daniel teaches a course on technical writing and wants to show students a short, real checklist for judging the URLs in a document. He has noticed that his students test only whether a page loads.

The link-review command in the anthropics/claude-cookbooks repository, stored at `.claude/commands/link-review.md`, gives him a broader example. Under the heading "Link Quality Checks," it has Claude run four checks on the specified changed files:

1. **Broken Links**: identify links that might be broken or malformed.
2. **Outdated Links**: check for links to deprecated resources or old documentation.
3. **Security**: ensure no links go to suspicious or potentially harmful sites.
4. **Best Practices**: check conventions such as using HTTPS where possible.

A link can load and still fail the second or third check, so Daniel can use the list to show that working is only one of four criteria.